The Sales Pipeline for GoHighLevel listing in the Claude plugin marketplace explains how MakeBox plans apply to the plugin: "One MakeBox plan covers all the tools and all MakeBox plugins for GoHighLevel." By that statement, a single plan extends to the full set of MakeBox tools for GoHighLevel, more than 700 actions, as well as to every plugin that MakeBox offers for GoHighLevel.